A bakery owner named Tobias is wary of redesign tools that fill a page with stock pictures and placeholder numbers. His page shows his own cakes, his real prices and the green of his shopfront, and he wants any new version to keep them.

The marketplace listing for the Website Redesign & Landing Page Design plugin addresses this concern. According to the listing, Claude views the page in a real browser and then builds a new version using the owner's own photos, prices and colors. The result is delivered as a finished HTML page. For Tobias, that means adding the plugin to Claude and sharing the link to his bakery's page; the listing says the redesign draws on his photos, prices and colors.